Garden centres use a buying assistant that looks up supplier prices, calls stock tools over many rounds and writes an order recommendation. Its developer is upgrading from Claude Fable 5 to Claude Fable 5.1. Her code edits the conversation history before each new request, and she runs the model at low effort, so she wants to know what deserves a second look.

"Prompting Claude Fable 5.1", which also covers Claude Mythos 5.1, lists the differences from Claude Fable 5: effort levels, finishing long tasks, user-facing progress updates, passing thinking blocks back unchanged, tool-call batching in agent loops, search triggering at low effort, formatting, and writing density.

Her history editing relates to passing thinking blocks back unchanged. Her low setting relates to effort levels and search triggering at low effort. The stock tools relate to tool-call batching, and the recommendation text to formatting and writing density.